The Message Batches API endpoint is not supported on `bedrock-runtime`, the Amazon Bedrock endpoint that serves Claude through `InvokeModel` and `Converse`. Four more API endpoints share that status: Models, Admin, Compliance, and Usage and Cost. The Messages API is supported, so an integration on this endpoint can send messages to Claude but cannot call any of those five.